# Comparison: Acting on a Federation Rule Versus Acting on Its Workspaces

The Claude API's beta organization federation rule endpoints sit under `/v1/organizations/federation_rules` and cover creating, listing, getting, updating and archiving rules, along with adding, listing and removing a rule's workspaces. Six of the eight take a `{federation_rule_id}` in the path, and they fall into two groups of three.

**The rule itself**

| Operation | Method | Path |
|---|---|---|
| Get Federation Rule | `GET` | `/v1/organizations/federation_rules/{federation_rule_id}` |
| Update Federation Rule | `POST` | `/v1/organizations/federation_rules/{federation_rule_id}` |
| Archive Federation Rule | `POST` | `/v1/organizations/federation_rules/{federation_rule_id}/archive` |

**The rule's workspaces**

| Operation | Method | Path |
|---|---|---|
| Add Federation Rule Workspace | `POST` | `/v1/organizations/federation_rules/{federation_rule_id}/workspaces` |
| List Federation Rule Workspaces | `GET` | `/v1/organizations/federation_rules/{federation_rule_id}/workspaces` |
| Remove Federation Rule Workspace | `DELETE` | `/v1/organizations/federation_rules/{federation_rule_id}/workspaces/{workspace_id}` |

Each group contains a pair that shares one path and differs only by method. On the rule's own path, `GET` reads the rule and `POST` updates it. On the `/workspaces` path, `GET` lists the rule's workspaces and `POST` adds one.

The third operation in each group has a path of its own, and here the methods diverge. A rule is archived with a `POST` to `/archive`, whereas a workspace is removed from a rule with `DELETE`. Remove Federation Rule Workspace is the only one of the eight operations that uses `DELETE`, and the only one that needs a second identifier, `{workspace_id}`.

Authentication does not differ between the groups. Archiving a rule, removing a workspace and the other four calls all require an OAuth access token with the `org:admin` scope.